`system.message` is the event type that Claude Managed Agents uses for system instructions added while a session is under way, on select models. Its effect begins with the turn in which it is sent and continues through every later turn. The event matters because the agent's own `system` field cannot change during a session. It is the Managed Agents counterpart of appending a `role: "system"` entry to `messages` in the Messages API.